**The `apiKey` option of the `Anthropic` client**

`apiKey` is the option that supplies the Claude API key to the `Anthropic` client in the Anthropic SDK for TypeScript. Its default is the value of the `ANTHROPIC_API_KEY` environment variable, read as `process.env['ANTHROPIC_API_KEY']`. Passing that value by hand repeats the default, so the option can be omitted whenever the variable is set.

```js
import Anthropic from '@anthropic-ai/sdk';

const client = new Anthropic({
  apiKey: process.env['ANTHROPIC_API_KEY'], // This is the default and can be omitted
});
```